**Why a commerce-agents reference MCP server listens on loopback**

Start one of the reference MCP servers from anthropics/commerce-agents and it will bind to loopback, so that only the local machine can reach it. Binding otherwise depends on a declaration: an environment variable has to state that an authenticating gateway sits in front of the server. Without that statement, the loopback binding stays. The rule is enforced in code, in the module `commerce_common/mcp_server.py`, by `enforce_local_only_bind`.